**Usage and cost reports in the Anthropic PHP SDK, versions 1.21.0 and 1.23.0**

The usage and cost reports gained three additions in the Anthropic PHP SDK over two releases. Version 1.21.0 (2026-12-14) added chat and session tags to the reports and added Claude Meetings to their product filter. Version 1.23.0 (2026-12-18) added Claude Science to that same product filter.